**Not telling the same story twice**

A high school history teacher named Devon has spent several conversations describing his classes to Claude: the grade he teaches, the units he covers, the way he likes handouts laid out. Now he wants to stop discussing and give Claude an actual job, and he dreads typing all that background again.

Claude's Memory feature is meant to spare him this. What Claude remembers in chat carries over into Cowork, so a user doesn't have to re-explain themselves when moving from a conversation to a task. Claude's changelog describes memory as working across chat and Cowork in the cloud. With memory on, Devon can move from chat to Cowork, and whatever Claude remembered comes with him. He can check beforehand which details were remembered by looking under Topics in Settings > Your Claude.